**An empty body on Stop Work**

`-d '{}'` in a curl call to the Claude API's beta Stop Work endpoint sends an empty JSON object as the body. Because the optional `force` parameter is absent, it keeps its default of `false`. The work item in the self-hosted environment therefore receives a graceful shutdown, not an immediate forced stop.

```bash
curl https://api.anthropic.com/v1/environments/$ENVIRONMENT_ID/work/$WORK_ID/stop \
    -H 'Content-Type: application/json' \
    -H 'anthropic-version: 2026-10-21' \
    -H 'anthropic-beta: managed-agents-2026-04-01' \
    -H "Authorization: Bearer $ANTHROPIC_API_KEY" \
    -d '{}'
```